Get Eligibility List is a Claude API endpoint in the beta User Profiles area that reads one version of an eligibility list. The version is identified by the `{eligibility_list_id}` segment at the end of the path, and the method is GET. Anthropic limits the endpoint to platforms that it has approved for this, so other callers cannot use it.

```
GET /v1/user_profiles/eligibility_lists/{eligibility_list_id}
```